**Writing tests for the Anthropic SDK for TypeScript**

Adding a header merge rule to `@anthropic-ai/sdk` carries a test obligation: every `HeadersLike` shape gets its own case in `tests/buildHeaders.test.ts`. The repository's CLAUDE.md gives further guidance for tests. Large expected values are handled with snapshots, and cases whose only difference is their input are handled with `test.each`. A test that has to parse SSE (server-sent events) does not get a new parser of its own; it reuses SDK internals such as `_iterSSEMessages`.